**Q: I believe the Zoom plugin's Windows recording listener treats a full disk as an error, unlike an ordinary stop. Have I got that right?**

You have. In the Windows Meeting SDK reference of the partner-built Zoom plugin (Anthropic's knowledge-work-plugins repository), the `MeetingRecordingCtrlEventListener` template's `onRecordingStatus` method handles five `RecordingStatus` values: `Recording_Start`, `Recording_Stop`, `Recording_DiskFull`, `Recording_Pause` and `Recording_Connecting`. `Recording_DiskFull` means that recording stopped because the disk is full, and it is the only one written to the error stream `std::cerr`. The other four go to `std::cout`, as does any unlisted status.

```cpp
case Recording_Stop:
    std::cout << "Recording stopped" << std::endl;
    break;
case Recording_DiskFull:
    std::cerr << "Recording stopped - disk full" << std::endl;
    break;
```